`prior-auth-review-skill` in Anthropic's anthropics/healthcare repository prompts for its inputs as PDF files. Four are required: the prior authorization request form (member info, requested service, provider details), clinical notes or H&P (history and physical examination), diagnostic imaging reports and laboratory results. Additional supporting documentation, such as PFTs or specialist consults, is optional. The user then picks option (A), uploading their own files by providing paths, or option (B), loading a pre-configured sample case from `assets/sample/`.